**Our prototype sets effort on Claude Mythos Preview via the Claude API. Can I count on that carrying over to Bedrock, Google Cloud or Foundry?**

Don't plan on it. Claude Mythos Preview is listed as supporting the effort parameter (the control over how many tokens Claude spends per response) on the Claude API, in both the Messages API and Managed Agents. It is absent from the effort model lists of every other platform: Amazon Bedrock, Amazon Bedrock (bedrock-runtime), Claude Platform on AWS, Claude Models on Google Cloud in both Anthropic managed and Google managed forms, and Microsoft Foundry under either hosting. Other Mythos models do appear on some of them. Claude Mythos 5.1, for instance, is listed for effort in the Messages API on Amazon Bedrock and on Microsoft Foundry (hosted on Anthropic).